A `processing_status` of `'ended'` means that a Message Batch, a set of Messages API requests sent as one group, has been processed and its output can be read. To reach each reply in the Anthropic TypeScript SDK, loop over the entries, check for a `"succeeded"` result type, and take `entry.result.message.content`. The entries come from passing the batch's ID to `client.messages.batches.results()`.

```typescript
// batch has finished: processing_status === 'ended'
const results = await client.messages.batches.results(batch.id);

for await (const entry of results) {
  if (entry.result.type !== "succeeded") continue;
  console.log(entry.result.message.content);
}
```